**Q: My Claude Code debug log mentions `cc-plugin-sec-default`, and I never installed that. What is it, and can I disable it?**

That's the debug log name of Claude Code's built-in guard. The guard is a policy mod named `sec-default@builtin`, and Claude Code loads it ahead of every mod that a user installs (mods are plugins that run code inside Claude Code). Users can't turn it off. It loads when the machine has managed settings or a `managed-mcp.json` file, or when the session runs on `/login` credentials for a Team or Enterprise plan. You can read its code, which is public in the `mods/sec-default` directory of the `anthropics/claude-code` repository on GitHub.